**Claude pooled budgets: who gets warned as the money runs down, and when?**

Admins with billing permissions get the warnings, and they arrive by email. The alerts go out at four points: 50%, 75%, 95%, and 100% of a budget. A pooled budget is the single monthly amount that a group shares on a Claude Enterprise account, so these emails show billing admins how much of it has been used. The 100% alert marks a fully spent budget, which matters because a member stops once every pooled budget they can use is used up, or earlier if their own limit runs out first.